**One revenue question, one reference file**

A user asks about revenue, and Claude has an Agent Skill named `bigquery-skill/` available. Its `SKILL.md` is an overview that points into a `reference/` directory holding `finance.md` (revenue metrics), `sales.md` (pipeline data) and `product.md` (usage analytics). Claude opens the overview, follows it to `reference/finance.md`, and reads just that file through bash. The sales and product files stay on disk and cost no context tokens until a task calls for them. Selective loading of this sort, enabled by keeping Skills on a filesystem, is called progressive disclosure.